If an NDA could be cleared for signature on default positions, a non-lawyer would have set the standards that the next non-lawyer depends on. That is the stated concern behind a precondition on GREEN, the one triage result that reaches signature with no lawyer reviewing the agreement. Claude must first find attorney-reviewed positions under `## NDA triage positions` in the practice profile; default or missing positions do not count. The rule belongs to nda-review, a skill in the commercial-legal plugin of Anthropic's claude-for-legal GitHub repository.